**`toolsets` in a GitHub entry**

`toolsets` is a string in a GitHub entry of `managedMcpServers`, a managed-configuration key of Claude Desktop on 3P (third-party). It names the github-mcp-server toolsets to enable, with commas between the names. When the field is blank, the bundled GitHub server uses its own default toolsets.

```json
{ "name": "github", "server": "github", "toolsets": "<toolset-1>,<toolset-2>" }
```